Picture an application that told Claude a tool call was underway by answering it with `status: "running"`, and then received a Messages API response that closed the turn, possibly with no content. Two rules apply. The application still owes the call's result and delivers it when the tool finishes. For an empty reply during that wait, a "Please continue" message is the wrong fix; the async tool steps for empty responses are the right one. This is how `stop_reason: "end_turn"` is read when async tools are in use.